**`client.beta.sessions.events.list` for teammate messages**

`client.beta.sessions.events.list` returns a Claude Managed Agents (beta) session's events after the fact. Filtering for `agent.thread_message_received` yields the raw `send_to_parent` payloads, meaning the reports that subagents sent to their coordinator, along with the advisor model's guidance. Joining the text blocks in each event's `content` gives the message body. Advisor content can be withheld, so the Python code below substitutes `[redacted]` when the joined text is empty.

```python
BETAS = ["managed-agents-2026-04-01"]

def text_of(content):
    return "".join(b.text for b in content if b.type == "text")

for ev in client.beta.sessions.events.list(session.id, limit=1000, betas=BETAS):
    if ev.type == "agent.thread_message_received":
        body = text_of(ev.content) or "[redacted]"
        print(ev.from_agent_name, body)
```